**Design question:** In Claude Managed Agents, I'd like every built-in tool on except the two that reach the web. Must I enumerate each tool that I want to keep?

**Expert reply:** No. The `agent_toolset_20260401` entry in the agent's `tools` list has two layers. `default_config` sets behavior for the whole toolset, and `configs` carries entries for individual tools, identified by `name`. Enable everything in the default, then list only the exceptions. In Python:

```python
{
    "type": "agent_toolset_20260401",
    "default_config": {"enabled": True, "permission_policy": {"type": "auto"}},
    "configs": [
        {"name": "web_fetch", "enabled": False},
        {"name": "web_search", "enabled": False},
    ],
}
```

With this entry, the toolset is enabled under the `auto` permission policy, while `web_fetch` and `web_search` are switched off. Leaving those two off is the recommended setup unless the job needs the web.